**Am I remembering correctly that an agency on Zingage doubled its care hours without growing its team?**

Yes. Anthropic's case study on Zingage, an AI agent platform for home-based care built on Claude, reports that one agency went from 4,000 to 8,000 managed care hours per week with the same team size. That result is for a single agency. The case study also lists a 97%+ automation rate, which comes with two conditions: it applies to targeted workflows, and it was reached once Zingage was fully deployed. It is not a claim that 97% of everything an agency does is automated.